`test-agent` is an agent defined in the file `.claude/agents/test-agent.md` of the anthropics/claude-agent-sdk-python repository on GitHub, which holds the Claude Agent SDK for Python. It serves as a test fixture, meaning a small piece of setup kept for testing, and its definition describes it as "A simple test agent for SDK testing". The name and description appear at the top of the file:

```markdown
name: test-agent
description: A simple test agent for SDK testing
```